**Steps to let a blocked plugin through the scan?**

*Claude Enterprise. I've read the files and trust the author. What do I click?*

You need to be an Owner or Primary Owner, or have a custom role with **Libraries** set to **Can manage**. Then:

1. In **Organization settings**, open the **Inventory** tab of **Plugins & skills**, or the **Plugins** page.
2. Select the row of the skill or plugin.
3. In the banner, select **Allow anyway…**. An update that's waiting shows **Allow this update anyway…** instead.
4. In the **Allow this version anyway?** dialog, select **Allow anyway**.

The allow reaches everyone in the organization with access to the plugin. Certain security scan results can't be allowed, and the banner says so in those cases.